Gus, a plumber, writes short, friendly emails. He worries that a bid drafted by Claude will sound like it came from a different company.

The proposal-builder skill in Anthropic's Small Business plugin tells Claude to match the proposal's tone to the owner's shared voice profile, a file that records how the owner writes. The skill's reason is that a proposal that reads nothing like the owner's emails is jarring, and the customer has usually already exchanged mail with the owner.

If no profile exists yet, Claude asks for three emails the owner was happy with. Gus can decline. In that case the skill has Claude write plain and neutral and say the proposal is un-voiced. The instruction on this point is firm: "Never invent a personality."